Not every migration step is a code change. If ZDR (zero data retention) applies to you, or your Messages API traffic goes through a cloud platform, there is a condition to satisfy as part of the move. It applies equally whether you start from an Opus model such as Claude Opus 4.8 or a Sonnet model such as Claude Sonnet 5.6. That condition is the data retention requirement for Claude Opus 5.6.